A consultant named Grace supports three clients: one calls Anthropic directly, one goes through AWS and one through Google Cloud. She has been keeping three separate key-registration scripts and suspects most of the code is duplicated.

The Create External Key examples for the Claude API, Claude Platform on AWS and Google Cloud (Anthropic managed) share the JSON body, the path suffix `/v1/organizations/external_keys` and the header `anthropic-version: 2026-10-21`. The base URL and authentication differ:

- The Claude API uses `https://api.anthropic.com` with `Authorization: Bearer $ANTHROPIC_API_KEY`.
- Claude Platform on AWS uses `https://aws-external-anthropic.$AWS_REGION.api.aws` with AWS SigV4 signing and an `x-amz-security-token` header, and it also sends `anthropic-workspace-id`.
- Google Cloud (Anthropic managed) uses `https://claude.googleapis.com/v1/projects/$ANTHROPIC_GOOGLE_CLOUD_PROJECT/locations/global/claudeOrganization/invoke` with a Bearer token from `gcloud auth application-default print-access-token`.

Grace can build the body in one function and switch the rest per client. On Claude Platform on AWS, alias ARNs are rejected for `kms_arn`.